A skeptical senior mechanic reads a diagnosis claiming that a machine has no earlier failures on file. He remembers working on it, and he wants to see how that claim was reached.

The breakdown-diagnosis skill in Anthropic's Claude for Manufacturing plugin requires a figures block for this. The block is a part of the output that must appear whenever the output states a count, a duration, a ratio or an absence. Every record count, every "N of M notes were usable" and every "no history found" appears there with the query behind it, and the prose quotes the block. The skill notes that claims about counts and absences have been wrong when written from memory.

Wording is controlled too. An absence found by a document search is reported as *not found by search*, never as *does not exist*. The format follows `../../shared/computed-figures.md`.